**Q: I run a small UG in Germany and noticed something called Legistry in the Claude marketplace. What is it for?**

Legistry is a connector, listed in the Claude marketplace, for German companies in the GmbH and UG legal forms, so your company type is one it targets. Its listing names three areas: company formation, bookkeeping and the annual financial statements (Jahresabschluss). In everyday use that means Claude can look up bookings and receipts, write invoices, and prepare filings for two authorities, the tax office (Finanzamt) and the trade office (Gewerbeamt). The listing is written in German and sums up the scope as "Gründung, Buchführung und Jahresabschluss für GmbH und UG".